**Deleting is what removes a transcript**

Until you delete it, the transcript of a Claude Managed Agents session remains stored, because sessions are stateful resources. That holds even when the session's tools executed on your own machines through self-hosted sandboxes (beta). The matching eligibility status for the feature is "not eligible" for zero data retention, abbreviated ZDR. The single carve-out applies to self-hosted Managed Agents under Legacy ZDR.